**I assume that if I set up the claude-cookbooks summarization eval correctly, every test goes green on a full run. True?**

No. The README for the summarization evaluation in Anthropic's claude-cookbooks repository says that not every test will pass out of the box, because its authors designed the evaluation to be moderately challenging. Some failing tests are therefore expected on an unmodified run. The README also gives a warning about full runs: executing the whole Promptfoo eval suite may require higher than normal rate limits. For that reason it suggests that you consider running only a subset of the tests in Promptfoo.